**Review comments on a draft onboarding note about MCP working groups**

A teammate drafted five lines about Model Context Protocol (MCP) working groups for new engineers. Each line is quoted below with the reviewer's correction.

> "Working groups are informal chat rooms."

Please rewrite this. MCP working groups deliver concrete outcomes, with SEPs, extensions, and code as examples, and each has a charter that fixes its scope, leads, and operations.

> "SDK questions go to `#sdk-wg`."

The channel is wrong: the SDK working group uses `#general-sdk-dev` on Discord. Add that Felix Weinberger leads it and that its job is keeping the official SDKs consistent, conformant, and current with the specification.

> "Inspector V2 is a command-line tool only."

This understates the scope. The Inspector V2 working group is working on a new web-based MCP inspector with one shared core across Web, CLI, and TUI. Its leads are Cliff Hall, Ola Hungerford, and Bob Dickinson, and its channel is `#inspector-v2-wg`.

> "The Transports group defines how servers push state change notifications."

That focus belongs to Tasks and Events, which also continues Tasks development. Transports works on evolving transport bindings and transport-adjacent protocol architecture. Kurtis Van Gent and Shaun Smith lead Transports, which uses `#transports-wg`.

> "Tasks and Events meets in `#tasks-wg`."

Remove the channel name, because Tasks and Events has no Discord channel listed yet. Name its four leads instead: Clare Liguori, Peter Alexander, Luca Chang, and Caitie McCaffrey.